You can't submit someone else's Claude plugin to your organization's library. A plugin that a colleague shared with you is ineligible, and so is one you installed from a marketplace or from the library itself. Your own plugin can be blocked too, if the Team or Enterprise organization has turned publishing off, and the organization owner is the person to ask in that case. Both situations look the same on screen: the plugin has no "Publish to org" option.